For a 3D-printing farm, a developer sketched an agent with three jobs: run shell scripts on the print server, edit printer profile files, and click through a desktop slicing program. Before writing the request code, she wanted to know which pieces needed a beta opt-in.

Anthropic released updated versions of three tools on February 24, 2025, and the requirement differed among them:

| Job | Tool version | Beta header |
|---|---|---|
| Shell scripts | `bash_20250124` | Not required |
| Profile files | `text_editor_20250124` | Not required |
| Desktop program | `computer_20250124` | `computer-use-2025-01-24` |

Only the computer use tool carried the requirement. Her requests for scripts and file edits could use the bash and text editor tools with no beta header, while any request using `computer_20250124` for the slicing program had to include `computer-use-2025-01-24`.